`notifications/prompts/list_changed` tells a Model Context Protocol (MCP) client that a server's list of available prompt templates has changed. In specification version 2026-07-28, servers that declared the `listChanged` capability SHOULD send it to clients that have opened a `subscriptions/listen` stream with `promptsListChanged: true`. The example notification carries a subscription ID in `params._meta`:

```json
{
  "jsonrpc": "2.0",
  "method": "notifications/prompts/list_changed",
  "params": {
    "_meta": {
      "io.modelcontextprotocol/subscriptionId": "listen-1"
    }
  }
}
```